**Q: I was going to request the `:admin` version of the Zoom calendar list scopes, like the ACL ones have. Those exist, don't they?**

They are not listed. The granular OAuth scopes reference in the Zoom plugin from Anthropic's `knowledge-work-plugins` repository shows Zoom Calendar's calendar list endpoints, which act on the user's own calendarList, with unsuffixed scopes only and no `:admin` or `:master` variant:

- Insert an existing calendar: `calendar:write:calendar_list`
- Get a specified calendar: `calendar:read:calendar_list`
- Update an existing calendar: `calendar:update:calendar_list`
- Delete an existing calendar: `calendar:delete:calendar_list`
- List the calendars: `calendar:read:list_calendar_lists`

The ACL endpoints differ, since scopes such as `calendar:write:acl` do have an `:admin` form. The listing scope ends in the plural `list_calendar_lists`.